Every time Hana rewords the instructions for her company's support-ticket summarizer, she pastes in three old tickets and judges the results by eye. She cannot say whether this week's wording beats last week's. The summarizer uses Claude through Amazon Bedrock.

What she lacks is an evaluation, or eval: a test of how well a prompt performs. The Claude Academy course "Claude with Amazon Bedrock" devotes its "Prompt evaluations" module to this. After an opening lesson called Prompt evaluation, it covers a typical eval workflow, generating test datasets, running the eval, model based grading and code based grading.

For Hana, the lesson on generating test datasets addresses her tiny sample of three tickets, and the two grading lessons address her habit of judging by eye. She can check her understanding with the module's quiz on prompt evaluations.